The curator of a museum's visitor guide forwards a brochure from a collections-database vendor. It lists everything the vendor's remote server can do under an open protocol, and callable lookups like "find object by accession number" are just one item. The developer needs to know how much of that list Claude could use without extra software.

The protocol is the Model Context Protocol (MCP), and the relevant feature is the MCP connector, in beta. It gives Claude access to a remote server's MCP tools through the Messages API. Of the whole feature set in the MCP specification, tool calls are currently the only part the connector supports.

So the object lookups are usable: the developer defines the server in `mcp_servers` and enables its tools with an `mcp_toolset` entry in `tools`. Anything in the brochure that is not a tool call falls outside the connector for now.